`billing_detail_updated` is an activity type returned by GET `/v1/compliance/activities` in the Claude API. It records that one of the organization's billing details was changed, and it does not include the value itself. Its `action` field says what the member did and takes one of five values: `proposal_accepted`, `proposal_declined`, `removed`, `set` or `unspecified`. The two proposal values refer to a change that Anthropic proposed and that was accepted or declined.